Alphabetical order, not the size of a metric, decides how reps appear when Claude lists their raw Common Room activity counts for a sales manager. Totals for the whole team may be shown as well, but scoring, ranking or comparing named reps is ruled out. The instruction is part of manager-report, the Common Room plugin's skill for reporting on team usage.